**Q: My team has far too many model outputs to review by hand. Can Claude do the grading, and what would I need to give it?**

Yes. The Claude documentation used in the Claude Cookbook guide "Retrieval augmented generation" (July 2, 2024) described using Claude to grade LLM outputs in three parts. Give Claude the output to be graded. Give it a detailed rubric, which is the set of evaluation criteria. Then ask it to evaluate the output against the rubric and determine whether it is correct. The guide's own end-to-end evaluation also relied on a model as grader: in the recorded run, Claude 3.5 Sonnet compared answers generated by Claude 3 Haiku with reference answers and returned a true or false verdict for each.